**Q: I'm writing a script to merge binder-gauntlet's per-design CSV with my own table of designs. How is that file laid out, and how do I tell controls apart?**

The dossier template in Anthropic's binder-gauntlet skill specifies one row per design. The binder sequence goes in the first column, so rows can be joined to whatever table lists the designs. After that comes one column per reported quantity, with self-explanatory names and units in the header. Example names include `af2ig_ipae_mean`, `boltz_dockq_to_design_min`, `monomer_plddt`, `consensus_pass`, `homodimer_iptm` and `net_charge_pH7.4`.

Controls appear in the same file as extra rows. A `role` column distinguishes them, with the values `design`, `positive_control`, `scramble` and `decoy`.